`claude --init-only` is silent when it succeeds: Claude Code runs `Setup` hooks and `SessionStart` hooks with the `startup` matcher, writes nothing to the terminal, and exits. To verify that the hooks executed, add `--debug-file` with a location for a log file in place of `<path>`, then look in that log for the Setup and SessionStart hook entries.

```bash
claude --debug-file <path> --init-only
```